**Moving to a higher plan tier from Claude Code**

Switching to a higher plan happens on an upgrade page that Claude Code can launch in your browser. On a connection where a browser can't be opened, such as an SSH session, Claude Code v2.1.323 and later show the page's URL instead, placed above the command's sign-in prompt. The command that handles both cases is `/upgrade`.